**Q: Can a hook inspect the actual JavaScript that Claude writes in Code Mode, not just the Bash or Edit calls it makes?**

Yes. Code Mode is an experimental Claude Code feature in which Claude writes JavaScript that makes tool calls, and a tool named `REPL` runs that JavaScript. Write a `PreToolUse` hook whose matcher is `REPL`, and read the code from this field of the hook's input:

```text
tool_input.code
```

That hook checks the code itself. The individual tool calls inside the code are controlled separately, with `deny` and `ask` rules or `PreToolUse` hooks written under each tool's usual name, such as `Bash` or an MCP tool's name.